An existing commerce agent might use a router or one agent per domain, keep a most-turns rule in a skill, or state one tool's rule in the prompt. The `anthropics/commerce-agents` reference handles both situations differently. It runs one model per conversation with procedures expressed as skills, using `stream_turn` in the shopping or merchant role's `orchestrator.py` and `SkillRegistry` in `commerce_common/skills.py`. It also positions every rule at the layer that fits its frequency of use. Within the commerce-builder Claude Code plugin, both patterns fall under the commerce-architecture skill.